**Is Claude Mythos 5.2 offered everywhere that Claude Fable 5.2 is?**

The lists differ by one entry. Organizations verified through Anthropic's verification programs can use Claude Mythos 5.2 as `claude-mythos-5-2` on the Claude API, on Claude Models on Google Cloud (both Anthropic managed and Google managed), and on Claude in Microsoft Foundry, on Anthropic infrastructure. It's also on Amazon Bedrock, on the `bedrock-runtime` endpoint only, through an inference profile ID such as `global.anthropic.claude-mythos-5-2`. Claude Platform on AWS is among the platforms for Claude Fable 5.2 but not among those for Claude Mythos 5.2. Without verification, none of these routes to Claude Mythos 5.2 is open.